Given the earlier text of a document, which word follows? Answering that question across a large unlabeled body of text is the task that autoregressive language models are given in their initial training. The model that underlies Claude, Anthropic's AI assistant, is one such autoregressive model, and this first training stage is called pretraining.